# Help desk reply: "The Claude Tag credential was created, but the billing call fails"

**Ticket.** "I added our billing key to a Claude Tag Bundle through the Claude Tag API and got a credential back. Claude still can't use the service from Slack. Can you read me the stored key so I can compare?"

**Reply.** We can't read it, and neither can you. No response from the Claude Tag API (beta, Claude Enterprise organizations only) contains a secret. For a `bearer` credential, `auth` shows the type and the header names with no values. The rest of the `bundle_credential` object is `id`, `bundle_id`, `display_name`, `allowed_hosts`, `path_prefixes`, `read_only`, `last_used_at`, `created_at` and `updated_at`.

Getting that object back also doesn't show that the key works, because the API never tries the secret against the service. Please check these in order:

1. **Timing.** Allow about a minute after creation before testing.
2. **Place.** Test by asking Claude to use the service in a channel where the Bundle is attached. Every Slack channel or workspace that should use the credentials needs the attachment.
3. **Header value.** Look at the code that created the credential. A `bearer` header's `value` has to be complete, scheme included:

```python
# Scheme missing
{"name": "Authorization", "value": secret}
# Whole value
{"name": "Authorization", "value": f"Bearer {secret}"}
```

4. **Stored settings.** Read the credential with the Python SDK. Pass the `apc_` ID from your create response's `id` as the positional argument and the Bundle's `capp_` ID as `bundle_id`. That differs from `create` and `list`, where the Bundle ID is positional.

```python
import anthropic

client = anthropic.Anthropic()

credential = client.beta.organization.claude_tag.bundles.credentials.retrieve(
    "apc_01SvpyRQK3nN6eH9uhRA7n1q",
    bundle_id="capp_011CZkZjLP1cWxj5EtMmdgbq",
)
print(credential.allowed_hosts)
```

Confirm that the hosts match the service that Claude is calling.